**Q: We turned Claude Tag off across Slack for a pilot, then added `inc-*` as an auto-join pattern so it would work in new incident channels. Why isn't it joining them?**

An auto-join pattern doesn't turn Claude on in a channel, and Claude won't join a matching channel while the **Enable Claude Tag** switch covering it is off. A new Slack channel has no setting of its own. It follows its workspace's setting, or the setting on the **Slack** page when the workspace has none, so your `inc-` channels inherit the off state.

To have Claude respond in one of them while it's off elsewhere, invite Claude to the channel in Slack. Then open that channel's page under **Claude's access > Channels** and turn on **Enable Claude Tag in this channel** at the top of the **General** tab.